Mentioning `@Claude` in the same Slack thread is how you retry after Claude Tag, the Claude app in Slack, stopped at a usage cap. It applies to all three caps: a Claude Tag spend limit, your individual extra usage limit, and the organization extra usage limit. Send the mention once the limit has been raised or the usage period has reset.